**whisper.cpp for verifying dialogue placement**

whisper.cpp can serve as a verification step in a video creation agent built with Claude. The developer adds a system prompt instruction telling Claude to use the bash tool to run whisper.cpp and generate caption files with timestamps. Claude then uses those timestamped captions to verify that the audio dialogue is placed correctly in the video. This is environment inspection applied to audio: Claude observes the result of its own work.